**The problem-selection workflow flagged a big issue with my idea. Do I throw everything out and start over?**

You don't start from scratch. For a major revision, the iteration protocol in the Meta-Framework of the Bio-Research plugin's scientific-problem-selection skill begins with pausing to acknowledge that the process is working, since it caught a problem. Next you return to the indicated skill, usually Skill 1 (ideation) or Skill 2 (risk assessment), and bring forward what you learned. The revised idea then runs through the workflow again, which the protocol says is faster the second time. Multiple iterations are acceptable under the protocol, which holds them to be better than spending years on the wrong project.